After a scan of an ended Claude Message Batch, the Python list of refused requests rebuilt for another model is either empty or populated. An empty list is falsy, so a one-line guard skips submission when there was nothing to retry. A populated list becomes a new batch whose ID the script can keep:

```python
client = anthropic.Anthropic()

if retries:
    batch = client.messages.batches.create(requests=retries)
    second_batch_id = batch.id
```

The list is `retries`, the ID comes from `batch.id`, and the Anthropic Python SDK call that does the submitting is `client.messages.batches.create(requests=retries)`.